The `idp_hint=claude` parameter asks your authorization server to sign a person in with Claude and skip your login form. When you test sign-up from a connector (beta) on a test server, you supply it yourself. As the test Claude account, add the server to Claude as a custom connector and connect it. At your authorization endpoint, append this to the URL and load it again:

```text
&idp_hint=claude
```

For an endpoint that redirects at once, copy its URL from the browser's network panel.